Troubleshooting a host that an agent cannot search or fetch in Claude Managed Agents means checking three layers. Look at the organization first: its domain restrictions apply inside sessions. Next, check whether the environment's networking is `limited`, because only then does its host list, `allowed_hosts`, bind the web tools. Finally, read the tool's entry in the toolset's `configs` array for an `allowed_domains` list that lacks the host or a `blocked_domains` list that names it. Any one of these can keep `web_search` or `web_fetch` away from the site.